**`max_tokens` and cost estimates under the Claude Sonnet 5.6 tokenizer**

`max_tokens` values and cost estimates need another look when Messages API code moves to Claude Sonnet 5.6 from Claude Sonnet 4.6, Claude Sonnet 4.5, Claude Sonnet 4 or Claude Haiku 4.5. The newer tokenizer turns identical text into about 30 percent more tokens, and the exact increase depends on the content. In the SDKs, the parameter is spelled `maxTokens` in Java and PHP and `MaxTokens` in C# and Go.